**We added the "Finishing work" prompt to our Claude Fable 5.2 agent. I assume the model will still check with us before anything dangerous, so we can drop our confirm dialog?**

Keep the dialog. The "Finishing work" text is Anthropic's suggested system prompt section for discouraging early stops, and one of its effects is that Claude Fable 5.2 asks for permission less often. The text does say that it leaves the need for confirmation on risky or destructive actions in place, but a model that asks less gives you fewer natural pauses to step in.

So hold on to a confirmation step of your own for risky or irreversible actions. If your agent can delete data, for example, have your application wait for a person to approve before that action runs.